Up to 2, up to 1, then 0: that is how the number of embedded scaffolds falls across Problem 1, Problem 2 and Problem 3 onward on a below-level math worksheet. The three stages are labeled Scaffolded, Guided and Independent, and the exit ticket, serving as the Mastery check, may carry 0–1 printed supports. This below-level fade pattern is part of rule R7, which orders each worksheet's problems by progressive cognitive demand, in the math reference of Anthropic's `k12-lesson-differentiation` skill.